A Claude API user profile stands for one end customer, meaning one of your customers who uses Claude through your product or platform. You create the profile and provide details about that customer, and Anthropic gives the new profile an ID. This ID is opaque: nothing from the details you entered is held in it. Its job is to travel with every request you make for that customer, which lets Anthropic separate that traffic from your own usage and from the traffic of your other customers.